**`export ROOMS_API_KEY=YOUR_KEY` before starting Claude Code**

`export ROOMS_API_KEY=YOUR_KEY` sets the environment variable `ROOMS_API_KEY` in your shell, where `YOUR_KEY` stands for your real API key. You need this step when your team's shared `.mcp.json`, the file that holds project-scope MCP servers for Claude Code, refers to `${ROOMS_API_KEY}` instead of containing a key. Set the variable first and start Claude Code afterward:

```bash
export ROOMS_API_KEY=YOUR_KEY
claude
```

Every teammate does this with a personal API key.